**Persistent exclusions in Anthropic Sandbox Runtime's Windows profile grant**

Persistent exclusions are paths inside the user's profile that Anthropic Sandbox Runtime (srt) on Windows (alpha) leaves out of the profile read grant for every session. That grant lets sandboxed commands read parts of the profile. Paths may be absolute or relative to the profile. They are passed as `profileExclude` to the install, as `exclude` to `grantWindowsProfileRead()`, or on the command line with a flag that can be repeated. An embedding program's own configuration directory is one example.

```
srt-win profile grant --exclude <path>
```